**API permissions and tool permission errors**

**API permissions**, on the Entra app registration behind the Claude for Government Microsoft 365 connector, lists the Microsoft Graph permissions that the application uses. If the permission that a connector tool needs is not approved on that registration, the tool returns a permission error in Claude Desktop. The repair has three steps in order: add the permission under **API permissions**, select **Grant admin consent** again, and then select the permission under **Access** on the **Microsoft 365** card of the Config page.